A solar installer's quoting system hands roof layout, permits, and financing to separate agents working together. The developer suspects that one of them has taken in far more material than it needs, but the application logs blend all three together.

The Claude Console session viewer separates them. In a multiagent session of Claude Managed Agents (beta), the zoomable timeline minimap draws one lane for each thread, and selecting a lane switches the view to that thread.

For the numbers, open the Inspector side panel and choose the **Threads** tab. It lists every thread with its status, context size, and cost, so an oversized context stands out. Select that thread to see details such as its agent, model, context usage, and cost, which identifies the agent to adjust. Start from `platform.claude.com/sessions`; the viewer requires the Developer or Admin role.